Before moving on with a setup-created certificate authority (CA) replacement for a Claude Enterprise MCP tunnel on Docker Compose, you need proof that the server certificate in `data/` was signed by the CA stored beside it. An `OK` is the only output that lets you proceed, and without it every certificate must stay unrevoked. The proof comes from `openssl verify`, run with `sudo` from the deployment directory:

```bash
sudo openssl verify -no-CApath -no-CAstore -CAfile data/ca.crt data/tls.crt
```